**Decision guide: what cold-start-interview does with an existing configuration**

The `cold-start-interview` skill, which sets up the `employment-legal` plugin in Anthropic's anthropics/claude-for-legal repository, starts by checking the plugin's configuration file. This is also the place where it writes the finished practice profile, creating parent directories as needed and taking its section scaffold from the template at `${CLAUDE_PLUGIN_ROOT}/CLAUDE.md`.

```
~/.claude/plugins/config/claude-for-legal/employment-legal/CLAUDE.md
```

**Was `--check-integrations` passed?** The interview is skipped. Claude re-runs only the "What's connected?" check from Part 0, the opening part of the interview, and rewrites the `## Available integrations` table in that file.

**Is the file missing?** The interview starts.

**Does the file contain `<!-- SETUP PAUSED AT: -->`?** Claude greets the user and offers to resume from the section named there.

**Does it have `[PLACEHOLDER]` markers and no pause comment?** The template was never completed. The user is offered a choice between starting fresh and resuming where the placeholders begin.

**Is it fully populated, with no placeholders and no pause comment?** The plugin is already configured, and setup is skipped unless `--redo` is given.

**Is there a profile at the old cache path?** The skill also covers migration from this location:

```
~/.claude/plugins/cache/claude-for-legal/employment-legal/*/CLAUDE.md
```

Two conditions apply. The cached CLAUDE.md must be populated, meaning it has no `[PLACEHOLDER]` markers, and it must exist at the cache path but not at the config path. When both hold, the skill instructs Claude to copy it to the config path and to tell the user what was migrated.